**My plugin passed `claude plugin validate`, yet I later found a field in the manifest that Claude Code doesn't recognize. Shouldn't validation have failed?**

Not by default. Unrecognized fields and missing metadata that the runtime tolerates don't fail an ordinary run, which can end with `Validation passed with warnings` and exit code `0`.

To make them fail, add `--strict`, which treats warnings as errors. Here is how to check a Claude Code plugin before committing it:

```bash
claude plugin validate ./my-plugin --strict
```

With the flag, a warning produces the verdict `Validation failed (--strict treats warnings as errors)` and exit code `1`. A `0` under `--strict` means the manifest loads and the run produced no warnings either.